A fitness-coaching app is retiring its old coach setup at noon, while several coaching conversations are still under way. The developer needs to know what happens to them.

In Claude Managed Agents, archiving affects new and existing sessions (runs of an agent) differently. New sessions can't reference an archived agent, environment or memory store, so conversations started after noon need resources that are still active.

Existing sessions continue running. The catch concerns the memory store: archiving it blocks writes, and writes from sessions already in progress don't reach it. A coach in mid-conversation keeps going, but workout notes it writes after noon never land in the archived store.

Archiving is permanent, with no unarchive. If those last notes matter, the developer waits for the open sessions to finish before archiving the memory store.